**503 authorization_check_unavailable: were we rejected?**

*Attaching our bucket gave a 503 with `authorization_check_unavailable`. Does that mean we're not approved, and is the workspace half-configured now?*

The error doesn't say you're unapproved, and nothing is half-configured. With customer-owned storage for Enterprise Frontier Safeguards (in beta), the Admin API's External Storage register, activate, and attach requests can return a 503 whose `error.details.error_code` is `authorization_check_unavailable` when Anthropic's approval couldn't be checked at that moment. The request changes nothing. A `Retry-After` header comes with the response: wait that many seconds, then send the identical request again. Missing approval is reported differently, as a 400 with `grant_required`.